Checking a Zoom Video SDK integration on Linux before deep debugging can follow a fixed sequence. Five confirmations come first: integration surface, then required credentials, lifecycle order, event/state handling, and cleanup and upgrade posture. Quick probes follow as the sixth step, a fast decision tree that links symptoms to likely causes is seventh, and source checkpoints listing documentation locations close the pass. This eight-step ordering comes from the Video SDK Linux 5-Minute Preflight Runbook in the Zoom plugin of Anthropic's knowledge-work-plugins GitHub repository.